Fewer tool calls than expected is not necessarily a fault in a Claude Opus 4.8 application. This model leans toward reasoning, and results are better for it most of the time. Where a product does need the tools called more often, a developer can spell out in the prompt when each tool is appropriate and how to use it properly, or can raise effort, the parameter balancing intelligence with token spend.